The founder of a three-person startup is also its only operations person. In one week she has to stand up a new graph database, find the most connected users in her data, tighten which addresses can reach the database, and check what it all costs. She would rather describe each job in a sentence than learn a separate screen for each.

According to its Claude marketplace listing, the Ultipa Model Context Protocol (MCP) server covers each of those jobs. The listing says users can provision and operate instances, run GQL queries and graph algorithms, manage backups and firewall rules, and view metrics and billing, "all through natural language." Mapped to her week, provisioning creates the database, a graph algorithm handles the connectedness question, firewall rules control access, and billing shows the cost. She types the request to Claude in ordinary words.